**Configuring Claude Desktop without a device management push**

No device management push is needed for an organization's Owners to set the Claude Desktop settings that are used most. Anthropic said in its claude.com changelog that Owners can now handle those settings from Organization settings. This ability to manage Desktop settings is a beta feature, and the plan it is offered on is Claude Enterprise.